**Can a `type: cloud` environment in Claude Managed Agents run the sandbox on my own servers?**

No, that is a different option. In Claude Managed Agents, which is in beta under the header `managed-agents-2026-04-01`, an environment describes the sandbox where the agent works, and one with `type: cloud` configures the cloud sandboxes that your sessions use. When you want sandboxes to execute on infrastructure you operate, the feature to use is self-hosted sandboxes. The decision comes down to location: choose a `cloud` environment for cloud sandboxes, and choose self-hosted sandboxes for your own infrastructure.